Halfway through a long research job, a product manager named Ingrid asks her developer how much the agent session has consumed so far: tokens, running time, tools and cost, all in one view.

In the beta Claude Managed Agents API, `BetaManagedAgentsSessionUsageSnapshot` is a point-in-time snapshot of a session's cumulative usage. It has seven fields, and every one is optional:

```
active_seconds
cache_creation
cache_read_input_tokens
input_tokens
list_cost
output_tokens
server_tool_use
```

Because the figures are cumulative, a snapshot describes the session's totals up to the moment it was taken, which is what Ingrid asked for. Because each field is optional, the developer's display code checks whether a field is present before showing it and leaves the row blank when it is absent.